A video studio's pipeline developer, Kofi, has a Model Context Protocol (MCP) client that gives up on render jobs even while the server keeps reporting steady headway. His quick patch was to wait indefinitely so long as updates keep coming, but one buggy server then sent updates all weekend without finishing.

MCP version 2026-07-28 covers both sides. Implementations MAY reset a request's timeout clock when they receive a progress notification corresponding to that request, since it implies that work is actually happening. Resetting is allowed, not required. However, implementations SHOULD always enforce a maximum timeout regardless of progress notifications, to limit the impact of a misbehaving client or server.

Kofi keeps two limits: a clock that restarts on each progress notification for the render, and an overall maximum that progress never extends.